**I keep hearing Notion mentioned as a Claude Managed Agents customer. What does it actually do with it?**

Notion runs its Custom Agents on Claude Managed Agents. Teams assign work to Claude straight from a task board, and Claude picks up the docs, meeting notes, and connected data around each task. The finished code, decks, and sites then land back in the workspace for review. Dozens of tasks run in parallel.

On time savings, Notion's team has described an early prototype turning roughly twelve hours of work into twenty minutes. That figure is the Notion team's own account and refers to the early prototype.